**Q: Added the refusal fallback middleware to my Claude client, and now an old call throws instantly with no network traffic. It still has `fallbacks` set. Related?**

**A:** Yes, that parameter is the cause. While the client-side refusal fallback middleware (beta) is in use, a request that sets `fallbacks` raises an SDK error before anything is sent. You see no traffic because the SDK stops the call locally and the Claude API never receives it.

Remove `fallbacks` from the request and put those entries in the middleware's fallback list instead. Entries in that list have the same shape as a `fallbacks` entry, and the middleware tries them in order when a response ends with `stop_reason: "refusal"`.